Tomás maintains a mobile app and has Claude fixing a crash in a Slack thread. A connection warning that Claude posted earlier has changed its wording, and he is about to ping Claude to ask what happened.

He can skip the ping. In Claude Tag, which is Claude working in Slack, a disconnect message appears when the sandbox machine running the session stops mid-turn. If Claude restarts on a fresh machine, it edits that message to read:

> I've restarted on a fresh machine. Uncommitted changes from before the restart may not have carried over, so I'll re-check my work before continuing. No need to mention me.

Tomás only has to wait for Claude to post in the thread. Claude re-checks its earlier work and then continues. The warning about uncommitted changes applies to files and drafts that existed only on the machine that stopped.